# Choosing a renderer for Zoom raw video on Linux

Linux applications built on the Zoom Video SDK must render video themselves, since that platform offers only the Raw Data Pipe, which delivers YUV420 frames. The Zoom plugin's Linux guide, `raw-data-vs-canvas.md` in Anthropic's knowledge-work-plugins repository, gives example renderers to start from. Whichever is chosen, the class implements `IZoomVideoSDKRawDataPipeDelegate` with the same two overrides:

```cpp
void onRawDataFrameReceived(YUVRawDataI420* data) override;
void onRawDataStatusChanged(RawDataStatus status) override;
```

**Does the application need to be cross-platform?** The guide labels Qt as the recommended option for that case.

**Is the interface built with GTK?** The guide has a GTK example that draws with Cairo.

**Is a lightweight option wanted?** SDL2 carries that label. Its example class, `SDL2VideoRenderer`, manages its own window: the constructor runs `SDL_Init(SDL_INIT_VIDEO)` and sets up a resizable 1280x720 window plus an `SDL_RENDERER_ACCELERATED` renderer, while the destructor tears down texture, renderer and window before calling `SDL_Quit()`.

**Will frames have to be converted to RGB?** This question separates the options. The Qt and GTK examples both convert every frame with `ConvertYUV420ToRGB`. For that job the guide recommends libyuv as the optimized method: the code includes `<libyuv/convert.h>`, and the package is installed as follows.

```bash
sudo apt install -y libyuv-dev
```

SDL2 skips this step. The guide names native YUV texture support as SDL2's advantage, so the Y, U and V planes can be displayed without any RGB conversion.